**Briefing for subject matter experts joining an agent build**

Subject matter experts (SMEs) are the people who know how the work is done today. The playbook of Anthropic's forward deployed engineers assigns them several jobs while an AI agent is evaluated.

Writing test cases is preferably not one of them. The engineers favor building evals from a snapshot of every production system the agent reads, taken for all cases in a period, over past cases that SMEs select and export by hand. Besides keeping SME time for review, this front-loads production setup and spares the team from tuning on offline data and then reworking the agent for live data. If read access to live data is not available early, SMEs may instead annotate historical cases with the reasoning behind each outcome. That route usually adds work in shadow mode (described below), because such records skew toward common paths and seldom contain the reasoning.

Review usually happens in a simple UI that requires no code. An evaluation harness sits behind it: one command runs every test case, grades the results and reports a score comparable between rounds. An agent converts SME feedback into proposed prompt or skill changes that an engineer reviews, and every correction becomes a new eval case.

SMEs also draft rubrics. Acceptance criteria become graders, either code-based checks for matchable answers or, for judgment calls, a model score against the SME rubric, with SMEs reviewing a sample. Graders are typically weighted by what an error costs; in most regulated workflows a missed error matters far more than a false alarm.

In production shadow mode the agent processes live cases alongside the current process without its outputs being acted on. SMEs grade both on the same rubric, and agent errors enter the golden dataset of real cases. Shadow mode also measures cost and latency, builds confidence and reveals integration problems absent from testing.